Tomás handles the budget for a small market-research firm. Most of the prompts his analysts send are short survey batches, but a few include very long interview transcripts, and he wants to know whether the long ones are billed differently.

With Claude Haiku 5.5 they are, because the price depends on prompt length, counted in tokens (the units in which the model measures text). For prompts under 100K tokens, Claude Haiku 5.5 costs $0.10 per million input tokens and $0.50 per million output tokens. For prompts over 100K tokens, it costs $0.50 per million input tokens and $2.50 per million output tokens.

Tomás therefore budgets the two groups separately. Ten million input tokens of short survey prompts cost $1.00, while the same ten million input tokens sent as prompts over 100K tokens cost $5.00.